Anthropic's example for the shared state pattern, where agents coordinate through a store they all read and write, is a research synthesis system. In "Multi-agent coordination patterns," one agent explores academic literature, another analyzes industry reports, a third examines patent filings and a fourth monitors news coverage. Findings go directly into the store, so the industry agent sees the academic agent's discoveries immediately, without waiting for a coordinator to route them. The store becomes an evolving knowledge base.